**Q: I need to run my import a second time in Claude Desktop on 3P, and I'm nervous about ending up with two of every chat. Will that happen?**

Importing the same export file again into Claude Desktop on third-party (3P) doesn't create duplicates, with two exceptions: the first import couldn't copy a session's attached files or output files, or the automatic copy has since copied the imported data to a new configuration. One side effect is that a design or slide deck that you deleted on the new device comes back. A new export behaves differently. If a session changed on the old device since the last export, it arrives on the new device as a separate session.